**Getting reasoning summaries back after leaving Claude Opus 4.6, 4.5 or 4.1**

Turning thinking on was enough to receive summarized reasoning from Claude Opus 4.6, Claude Opus 4.5 and Claude Opus 4.1. On Claude Opus 5.6 the summaries are opt-in, so an application that showed them has to request them. The request does so through the `display` field inside `thinking`, set to `"summarized"`, as in this Messages API body:

```json
{
  "model": "claude-opus-5-6",
  "max_tokens": 16000,
  "thinking": { "type": "adaptive", "display": "summarized" },
  "messages": [{ "role": "user", "content": "..." }]
}
```